To keep Zoom's DLLs, headers and `sdk.lib` with a Windows app for both architectures, the Zoom plugin's `zoom-meeting-sdk-windows` skill has you copy the Meeting SDK package into the app folder with `xcopy /E /I`, running it once for `x64` and again for `x86`. The result is an `SDK` folder arranged like this:

```
your-project/
  YourApp/
    SDK/
      x64/
        bin/          # DLL files and dependencies
        h/            # Header files
        lib/          # sdk.lib
      x86/
        bin/
        h/
        lib/
    YourApp.cpp
    YourApp.vcxproj
    config.json
```

The plugin is partner-built and lives in Anthropic's knowledge-work-plugins repository.